**What the Claude Code JetBrains plugin runs**

The Claude Code JetBrains plugin works by running the `claude` command in the IDE's integrated terminal and then connecting to it. No copy of the Claude Code command-line interface (CLI) is bundled with the plugin. A working setup therefore has two installed pieces: the Claude Code CLI, which supplies the `claude` command, and the JetBrains plugin, which links that command to the IDE.